# On-call runbook: the nightly review job

**Scope.** The job is a Claude API deployment declared in `deployments/nightly.md` and managed with the `ant` CLI's `ant apply` command.

## What is configured

```yaml
resources:
  - path: ../memory_stores/review-notes.yaml
    access: read_write
schedule:
  type: cron
  expression: "0 3 * * *"
  timezone: America/Los_Angeles
```

These frontmatter keys set the nightly schedule and attach the review-notes memory store with `read_write` access. Every session opens with the prose below the frontmatter: "Review any open pull requests. Start with the oldest."

## Before you touch anything

Confirm the CLI version on your machine. `ant apply` needs 1.30.0 or later. If the repository includes vault files, the minimum rises to 1.34.0. If any agent uses a file path under `multiagent.subagents.predefined_agents` or `multiagent.workflows.predefined_agents`, it rises to 1.40.0.

## Changing the schedule or opening message

1. Edit `expression`, `timezone` or the prose in `deployments/nightly.md`.
2. Run `ant apply --dry-run .` to print the detailed plan without changing anything. Updates appear as field-by-field diffs, and new resources appear with their fields.
3. Run `ant apply .` in an interactive terminal. At the prompt, `d` brings up the same details and `y` approves.

## Starting a session with the reviewer by hand

You need the agent's ID, and it is in `claude-lock.json`, the lockfile that `ant apply` writes. Open the `resources` object, find the key matching the agent's file path, such as `"./agents/reviewer.md"`, and read `id`. The entry also carries `kind`, `version`, `hash` and `stamp`, and a `kind` of `"agent"` confirms that you are reading an agent's entry.